`github_token_import` is the Compliance API activity type for a user's attempt to import a personal GitHub access token for use with Claude Code. It records the attempt, so its presence alone does not mean the import succeeded. The `result` field indicates the outcome: imported, rejected, or failed. The type is available in the `activity_types[]` filter of `GET /v1/compliance/activities`.